**Our cost table has a two-value tier column (`standard`, `batch`) and a two-decimal amount column. Will rows from `/v1/organizations/analytics/cost` fit?**

Both columns need widening. The legacy cost report only ever said `standard` or `batch`, but the beta Usage and Cost Analytics API reports the actual `service_tier`. Its `amount`, a string in cents, has six decimal places: `"123.450000"` where you used to get `"123.45"`.

Consider new columns too. `list_amount` gives the cost at list prices, and `requests` gives a request count, although it's `null` when you group by `cost_type` or `token_type`. The endpoint also accepts every filter, plus `1m` and `1h` buckets, so rows need not be daily.